A contributor's pull request to Anthropic's PHP library passed every automated check, yet the reviewer objected that a built-in helper it called was too new. He asks why a passing build isn't enough.

The Anthropic SDK for PHP supports PHP 8.1, while its CI runs PHP 8.3. A green CI run therefore doesn't show that the code works on the oldest supported version. REVIEW.md in anthropics/anthropic-sdk-php tells reviewers to report as Important any call to a function added after PHP 8.1. Its examples are `ini_parse_quantity()`, `json_validate()`, `str_increment()`, `mb_str_pad()`, `array_find()` and `array_any()`. These are examples rather than a full list, so any function newer than 8.1 counts. He needs to rewrite the call using only what PHP 8.1 provides.